A platform engineer is testing Claude Code against a provider and wants to rule out reuse of earlier content while he tracks down odd results. Disabling prompt caching is occasionally useful for debugging caching behavior with a specific model or provider. He turns it off by setting one of five environment variables to `1`:

- `DISABLE_PROMPT_CACHING` disables it for all models.
- `DISABLE_PROMPT_CACHING_HAIKU` targets the default Haiku model.
- `DISABLE_PROMPT_CACHING_SONNET` targets the default Sonnet model.
- `DISABLE_PROMPT_CACHING_OPUS` targets the default Opus model.
- `DISABLE_PROMPT_CACHING_FABLE` targets Fable only.

```bash
export DISABLE_PROMPT_CACHING=1
```

Without caching, the API reprocesses the full history on every turn, which gives up the speed and cost savings that caching provides.